A returning clinic student remembers older tools for filling out forms and for writing easy-to-read letters to clients. He still sees folders with those names and asks which commands he should use this semester.

In the legal-clinic plugin of Anthropic's claude-for-legal repository, both of those skills are deprecated and kept for reference only. The `form-generation` skill points to `/draft`, which produces jurisdiction-aware first drafts such as asylum applications, eviction answers, protective orders and demand letters. The `plain-language-letters` skill points to two commands: `/client-letter`, for routine correspondence from templates, and `/status client`, for a case summary written for the client.

For a form he runs `/draft`, and for client writing he picks `/client-letter` or `/status client`. Each output is a draft for student analysis and attorney review.